Writing his first agent in Python, Tomás keeps printing Claude's reply too early. He gets a sentence like "now let me calculate" and no result, so he has started guessing from the wording whether Claude is finished.

The stop reason on each Claude API response answers that question. The Claude Cookbook guide on Programmatic Tool Calling (November 24, 2025) shows both cases in its baseline run, which used regular tool calling on `claude-sonnet-4-6`. The second-to-last response had stop reason `tool_use`. It held one text block followed by six tool use blocks, each requesting a `get_custom_budget` call for a different engineer. The final response had stop reason `end_turn` and a single text block containing the expense analysis.

So Tomás can read the stop reason instead of the prose: in that run, `tool_use` accompanied requests for more tool calls, and `end_turn` accompanied the finished answer.